**What `-1` means in a memory file read**

When the second number in a line range is `-1`, your handler returns the text file from the starting line to its end. The request below therefore covers line 40 onward:

```json
{"command": "view", "path": "/memories/notes.txt", "view_range": [40, -1]}
```

With an ordinary end line, as in `[1, 10]`, only the lines in that span come back. The range can also be left out altogether. This is the optional `view_range` parameter of the Claude API memory tool's `view` command, which also lists directories, though ranges apply to text files.